Currently operative regulatory text, rather than a stored reference table, is meant to underpin a gap analysis of an AI law. The research asks what a provider/builder, deployer, importer or distributor owes in the company's role, and where the system sits in the regime's own tiers (prohibited, high-risk, limited-risk, minimal, or an equivalent). It also separates live obligations from phased-in ones and looks for delegated acts, implementing acts and regulator guidance. Ambiguous points go to an attorney, and citations point precisely to primary sources. Claude receives these directions from `reg-gap-analysis`, a skill in the claude-for-legal AI Governance plugin published by Anthropic.